**A first reply should contain a real answer**

A prospect who sends an inquiry already expects someone to be in touch, so a reply promising only that wastes the moment when a real answer could win the job. A better reply addresses the question, as in this example: "Yes — we cover multi-building portfolios on one service plan, and six is well inside what we handle." That sample reply then offers times to walk the sites. Both the reasoning and the example come from the gotchas file of speed-to-lead, a skill in Anthropic's Small Business plugin, which directs Claude away from generic acknowledgements.